**Prototyping on Claude Managed Agents, and I can't predict which hosts the agent will contact. What is the most open setting?**

Set the type in the environment's `networking` block to `unrestricted`:

```json
{
  "networking": {
    "type": "unrestricted"
  }
}
```

An environment is the template from which Claude Managed Agents (beta) starts containers, and this policy gives those containers full egress, meaning outbound network access. One exception remains: a general safety blocklist still applies.

The policy also places no limit on the `web_search` and `web_fetch` tools, which run on Anthropic's servers. If the prototype doesn't need the web, turn them off with `enabled: false` on each tool's `configs` entry in the agent toolset. The other policy, `limited`, denies access by default.